**Our `mcp-proxy` log has `request completed` lines for several MCP servers. How do I pick out the one for my test and read the result?**

Match on `request_host`. In a Claude Enterprise MCP tunnel, each `request completed` line from `mcp-proxy`, the tunnel stack's proxy, carries the connector's hostname in that field. If you tested the connector at `https://docs.abc123.tunnel.anthropic.com/mcp`, look for `docs.abc123.tunnel.anthropic.com`. Then read `status` on the same line, which holds the response that your MCP server gave. The tunnel works if `status` is `200` or `202` at the time of the request, so confirm that the line belongs to the tool call you just made. A `401` is normal before sign-in, and any other status for the call needs investigation.